Because every required qualification filters out applicants, Anthropic's Small Business plugin has Claude check each one with a question: "Would we reject a strong candidate who didn't have this?" A no sends the qualification to the Preferred (nice to have) list, meant for traits that mark someone as exceptional without being dealbreakers, which keeps the Required list short. Together the two lists form What We're Looking For in the job-post-builder skill's Job Post Structure Guide.